**Isn't "Claude Platform on AWS" just another name for Amazon Bedrock? We'd like Claude Code charged through AWS Marketplace.**

No, they are two separate deployment options for Claude Code, and Claude Platform on AWS is the one you want. It is best for organizations seeking AWS Marketplace billing together with Claude API features, and it charges pay-as-you-go through AWS Marketplace. Amazon Bedrock is billed pay-as-you-go through AWS and is best for AWS-native deployments.

The mix-up is understandable, because the two share several traits. Like Bedrock, Claude Platform on AWS runs in multiple AWS regions, accepts an API key or AWS credentials for authentication, reports cost in AWS Cost Explorer, and offers IAM policies and CloudTrail as enterprise features.